`uploads.example.com` is blocked in a Bundle, yet will every request from Claude to it be refused? That depends partly on where Claude runs. If its sandbox, called the environment, is self-hosted, requests might take a route that skips the layer applying Claude Tag's allow and block entries. That layer is Agent Proxy, and domain entries depend on it. The caveat covers both entry types managed with the beta Claude Tag API, which is open only to Claude Enterprise organizations.